Having built working helpers on her laptop, a purchasing analyst wants to know where each part ends up if she moves them to hosted infrastructure. Shahboz Ibragimov of Anthropic's Japan team made that move from a prototype in Claude to Claude Managed Agents (beta) and laid out the mapping in October 2026.

Each skill, the instructions for one job, became the agent's system prompt. Each scheduled task became a schedule on the agent's deployment. The shared laptop folder that had held the knowledge base became a memory store, which every agent in his fleet reads and writes.

He still asks for changes in plain language, now all in one Slack channel. Each change to an agent's instructions is saved as a new version, so each agent keeps a numbered history of its instructions. Seeing every change he had made was one of his reasons for moving.